`auto` is the permission policy recommended for the prebuilt toolset in Claude Managed Agents. The full recommendation is to enable `agent_toolset_20260401`, apply `auto` to it, disable both `web_fetch` and `web_search`, and switch a web tool on only when the job needs it.

```json
{
  "tools": [
    {
      "type": "agent_toolset_20260401",
      "default_config": { "enabled": true, "permission_policy": { "type": "auto" } },
      "configs": [
        { "name": "web_fetch", "enabled": false },
        { "name": "web_search", "enabled": false }
      ]
    }
  ]
}
```